A rejected token and a missing token produce different statuses for an HTTP MCP (Model Context Protocol) server in Claude Code. When the server expects a token that you haven't configured, the status reads `! Needs authentication`. When you did configure one in `headers.Authorization` and the server refuses it, the status can be `Failed to connect` or `Connection error`. Those same two statuses also cover a server that never started and a URL that gave no response, so seeing one of them doesn't by itself prove the token is the cause.